Thirty rooftop inverters report to a solar installer's monitoring app. Asking its assistant which ones are underperforming is slow, because with traditional tool use every reading means another trip through the model before the next lookup starts.

A workflow with this many tool calls fits programmatic tool calling on the Claude API. Claude writes a Python script that invokes the developer's tool inside a code execution container, a sandbox where the code runs. The script makes the lookups without the model being sampled once per call, so latency drops.

To switch over, the developer includes the code execution tool at version `code_execution_20260120` or later and adds `"allowed_callers": ["code_execution_20260120"]` to the inverter tool's definition. The request needs a supported model such as `claude-sonnet-5-6`. The application still answers each `tool_use` block with a result.